Where a review remark is posted depends on what kind of remark it is, under the pull request review command in anthropics/claude-code-action. Claude is told to raise a specific issue as an inline comment, while a general observation or praise belongs in a top-level comment. One further instruction covers length: "Keep feedback concise." These placement and length rules come from the `review-pr` command, which the Claude Code Action repository defines in `.claude/commands/review-pr.md`.